**Q: I'm not technical at all, and I'm curious whether any non-technical founders have said they personally shipped product changes with Claude Code. Any examples?**

Mads Lunau Liechti, co-founder of Parahelp, said so in "The Claude Code guide for startups," dated August 20, 2026. He described two changes at once: "Not only were engineers shipping much more, but non-technical people (like me) were also suddenly shipping UI changes and other product improvements." UI here means user interface. His comment appears under the guide's first principle, "Everyone ships," which holds that agentic coding lowers the barrier to entry so that the person who understands a problem can ship the first version of the fix.